**When reordering a coordinator's list changes agent versions**

Moving an entry to another position in a Managed Agents coordinator's list, or giving it a different `id`, advances it to the latest version of the agent if no version was written down. Apart from those two changes, such an entry remains on whichever version was newest at the time it was added, and deleting a previously written number leaves the current one in place. This is how the Anthropic Terraform provider's `anthropic_beta_agent` resource treats an absent `version` in `multiagent.coordinator.agents.agent`.

```terraform
agents = [
  { agent = { id = anthropic_beta_agent.worker.id } },
  { agent = { id = anthropic_beta_agent.reviewer.id } }
]
```